**A colleague mentioned `tool_addition`. What is it for, and do I need a beta?**

You do: it is available under the `inline-tools-2026-09-15` beta of the Claude API. It solves a preserved-thinking problem. Models that run the prefix check, such as Claude Fable 5.1, invalidate earlier `thinking` blocks when the tool list is edited mid-conversation, reporting `tool_schema_changed` for an altered definition or `tool_set_changed` for an added or removed plain tool. With the beta, a harness appends a `tool_addition` that carries the new tool definition. The form is append-only, so the original list and the earlier history stay untouched and the existing thinking remains valid. The other approach is to freeze each tool's text and add or withdraw tools by reference.